Claude Sonnet 5.5, Claude Haiku 5.5, Claude Opus 5.5 and Claude Opus 5 form the common core of Messages API classifier refusals, the responses in which a safety classifier declines a request. Each of the four is listed as Available on Amazon Bedrock, Amazon Bedrock (bedrock-runtime), Claude Platform on AWS, Claude Models on Google Cloud (Anthropic managed and Google managed) and Microsoft Foundry (hosted on Anthropic and on Azure). Every other covered model is missing from at least one of those platforms.